Claude in Microsoft Foundry has an exception to the usual self-service linking of cloud accounts in Anthropic's Verification Portal. If your own customers use Claude through your product on Foundry, you shouldn't link the Azure subscription yourself. Your Anthropic account team makes the link, and what they link is your Foundry organization.